**Someone on my team claims `ThinkingConfigDisabled` works on any current Claude model as long as effort is low. True for our C# code?**

That rule belongs to Claude Opus 5 only. With the Anthropic C# SDK, Claude Opus 5 accepts `ThinkingConfigDisabled`, the class that turns thinking off, when effort (`OutputConfig.Effort`) is `high` or lower. Combining it with `xhigh` or `max` on that model returns a 400.

Claude Opus 5.6, Claude Sonnet 5.6 and Claude Opus 5.5 are stricter. Thinking is always on for them, and `ThinkingConfigDisabled` returns a 400 at every effort level, so lowering effort doesn't get the request accepted. For those three models, omit `Thinking` or send `ThinkingConfigAdaptive`, and use `OutputConfig.Effort` to control how deep the thinking goes.